**My Claude Managed Agents coordinator already discussed the file locations with me. Do its subagents know them too?**

They don't. In a Managed Agents multiagent session (beta), each agent runs in its own thread, an isolated event stream with its own conversation history. Threads share the container's filesystem but not each other's conversation. A subagent works on the same disk as the coordinator, yet sees nothing of what you and the coordinator said.

Every delegated task must therefore include its input and output file paths. In a document pipeline, tell the extractor which document to read and where to write its JSON file, and give the verifier the paths of both that file and the original document. Put this rule in the coordinator's `system` prompt, along with the constraints and report format each task should carry.